The accessibility-review skill in Anthropic's Design plugin (knowledge-work-plugins repository) gives Claude extra instructions for when a design tool connector is connected, written in the skill as the placeholder `~~design tool`. In that case Claude is told to inspect color values, font sizes and touch targets directly from Figma, and to check component ARIA roles and keyboard behavior in the design spec.